**One role instead of two when Claude apps gateway runs on EKS**

Invoking Claude models on Amazon Bedrock and reading the gateway's secrets are split across two IAM roles when Claude apps gateway runs on ECS: a task role for Bedrock and an execution role for secrets. If you pick Amazon EKS in the worked AWS example, the same two policy documents are reused, but neither ECS role holds them. Both are attached to an IAM Roles for Service Accounts role, known as an IRSA role.